New issues triaged overnight, with draft pull requests opened for the small issues, is the outcome an Anthropic workshop sets for its scheduling exercise. Participants get there by putting recurring work on a schedule for Claude Code, so the results are ready by the time they log on. The workshop that teaches this is Claude Code, Level 2.